**Pro plan, Claude Science, website lookups failing. Which toggles matter?**

On a Pro, Max, or Ultra plan, go to **Settings > Capabilities** (claude.ai/settings/capabilities) and check three things when Claude Science (beta) can't reach a website or database:

* **Use the internet while making files** is on. Some accounts label this toggle **Allow network egress**.
* **Allow plugin-listed web requests** is on as well.
* No new plugin site is sitting there waiting for your approval. A notice about new resources means you should allow the new sites.

After that, ask Claude again. On Team and Enterprise plans these controls belong to an Owner, in the organization's settings.